**Troubleshooting: List project collaborators in the Claude Compliance API**

These entries cover `GET /v1/compliance/apps/projects/{project_id}/collaborators`, which returns the role assignments on a Claude project.

**Only 20 collaborators come back, although the project has more.**
The optional `limit` query parameter caps the number of results, and it defaults to 20. It accepts values from 1 to 100. Raise it if larger pages help, and check the boolean `has_more` in the response, which tells whether more records exist beyond the current result set.

**The script does not advance to later results.**
The token has a different name in each direction. The response carries it as `next_page` (a string or null), and the next request sends it as the `page` query parameter.

**Code that decodes or edits the page token is fragile.**
The token is opaque. Its format may change without notice, so a client should not parse or interpret it. Pass along exactly the string that was received.

**An entry has `"type": "user"` but `user_id` is null.**
This is an expected value. For an individual user, `user_id` normally holds a tagged ID, and it is null when that user's account has since been deleted. Code that reads `user_id` needs to accept both a string and null.

**It is unclear which headers to send.**
The endpoint takes `anthropic-version`, while `x-api-key` is optional. A request can authenticate with a bearer token by using these two headers:

```bash
-H 'anthropic-version: 2026-10-21' \
-H "Authorization: Bearer $ANTHROPIC_COMPLIANCE_API_KEY"
```